**What you set up to follow the Claude Academy MCP course**

Learners who want to practice building a Model Context Protocol (MCP) server in Python work on a small command-line chatbot that includes both an MCP client and a server (`mcp_server.py`). It needs an Anthropic API key, which goes in `.env`, and its dependencies, which pip can install although uv is the recommended tool. Version 1 of the MCP Python SDK is what it runs on. The lessons of Claude Academy's "Introduction to Model Context Protocol" build on this chatbot, which is downloaded as `cli_project.zip`.